Reading his gateway's access logs, an operator named Idris notices that Claude Code's startup requests to `/v1/models` look inconsistent. Some laptops send two credential headers and others send one, and he suspects misconfigured machines.

The Claude Code version explains it. These requests come from gateway model discovery, enabled by `CLAUDE_CODE_ENABLE_GATEWAY_MODEL_DISCOVERY=1` for Anthropic Messages gateways, which fills the `/model` picker.

* From v2.1.248 onward, Claude Code attaches both `Authorization` and `x-api-key`, leaving out whichever header has no value that resolves.
* Versions before v2.1.248 send a single header: `Authorization` if `ANTHROPIC_AUTH_TOKEN` is set, and `x-api-key` in every other case.

A one-header request can therefore come from an older client, or from a newer one where only one value resolved. Idris should compare each laptop's version and configured credentials before calling it broken.